**Where does `mcpClient` come from?**

*Examples call `mcpTools(tools, mcpClient)`, but I can't see how that client is created. I expected the Anthropic package to export it.*

It comes from the Model Context Protocol (MCP) SDK, `@modelcontextprotocol/sdk`. The Anthropic TypeScript SDK's beta MCP helpers convert MCP types to Claude API types, and your code sets up the connection. For a local server, import `Client` and `StdioClientTransport`, give the transport the `command` and `args` for the server, name and version the client, and then connect:

```typescript
import { Client } from "@modelcontextprotocol/sdk/client/index.js";
import { StdioClientTransport } from "@modelcontextprotocol/sdk/client/stdio.js";

const transport = new StdioClientTransport({ command: "mcp-server", args: [] });
const mcpClient = new Client({ name: "my-client", version: "1.0.0" });
await mcpClient.connect(transport);
```

Once `connect()` resolves, call `mcpClient.listTools()`, `getPrompt()` or `readResource()` and pass the results to the helpers.